**Surely good example dialogues make written rules redundant? I'd rather not maintain both in my Claude customer service prompt.**

Keep both. A Claude support prompt should spell out important dos and don'ts for dealing with customers in addition to the sample conversations. You might draw them from brand guardrails or support policies you already have.

Anthropic's Python insurance chatbot stores its rules in a dedicated constant, `ADDITIONAL_GUARDRAILS`, as a numbered list. It opens like this (first two of five rules shown):

```python
ADDITIONAL_GUARDRAILS = """Please adhere to the following guardrails:
1. Only provide information about insurance types listed in our offerings.
2. If asked about an insurance type we don't offer, politely state
that we don't provide that service.
"""
```

Several of its rules, such as the ban on mentioning competitors, have no dedicated sample conversation and appear only in this list.